**A yes/no test for "a fallback served this"**

*Experienced with the Messages API, new to the beta `fallbacks` parameter. What condition should my bash script test to flag turns that the fallback model handled for `claude-fable-5-2`?*

Test two things together. First, `usage.iterations` must contain an entry of type `fallback_message`. This signal also covers sticky turns, where a fallback model serves the turn without any `fallback` block in `content`. Second, `stop_reason` must not be `"refusal"`, because the fallback model can refuse too.

```bash
if [ "$(echo "$response" | jq -r '.stop_reason')" != "refusal" ] && \
   echo "$response" | jq -e '[.usage.iterations[]? | select(.type == "fallback_message")] | length > 0' > /dev/null; then
  echo "fallback model served this turn"
fi
```

`$response` is the JSON body that the Claude API returned.